A vault and the credentials stored in it form the authentication layer of Claude Managed Agents (beta header `managed-agents-2026-04-01`). The developer registers a credential for a third-party service a single time, and afterward points to it by ID whenever a session is created. Because of that registration step, the application has no secret store of its own to operate and does not send tokens with each call. It also keeps track of which end user the agent was acting for.